`claude plugin validate` checks names and relative paths in a Claude Code plugin marketplace. It reports a marketplace name or a plugin name that breaks the naming rules. It also reports a relative `source` in `marketplace.json` that contains `..`, where `source` is the plugin entry field that tells Claude Code where to fetch the plugin. Relative paths start at the marketplace root, the directory that contains `.claude-plugin/`, so a correct value looks like `"./plugins/my-first-plugin"`.